**Q: I keep flipping between my terminal and Unreal Editor all day. Is there a way to have Claude Code drive the editor itself?**

Yes. Unreal Engine Skills is a Claude Code plugin, listed in the plugin marketplace on claude.com, that does this. It lets you control Unreal Editor directly from Claude Code, and the connection runs through the Model Context Protocol (MCP). The listing describes editor work such as spawning actors, editing blueprints and running automation tests, all without leaving your terminal. Some setup is needed on the Unreal side first: the ModelContextProtocol and AllToolsets plugins must be enabled in Unreal Editor, and the MCP server has to be started from the console.